**So I've added the `pptx` Skill to my Messages API request for `claude-opus-5-6`. I figured my prompt must also order Claude to use it by name, or else it just sits there. Is that how it works?**

Describing the task is enough. With Agent Skills listed in `container.skills` and code execution enabled, Claude matches your task to the relevant Skill automatically. Send `claude-opus-5-6` the prompt "Create a presentation about renewable energy with 5 slides" and it determines that the PowerPoint Skill applies.

It then loads that Skill's full instructions. This is the second level of progressive disclosure, the staged loading of Skills: at the first level Claude has only each Skill's metadata, its name and description. With the instructions loaded, Claude runs the Skill's code to build the presentation.